**Workflow run states: running, idle, ended**

In Claude Managed Agents (beta, header `managed-agents-2026-04-01`), a workflow run is one execution of a workflow, a program that an agent writes to run many agents and combine their results. A run is in one of three states: running, idle, or ended. Idle means paused. A new run can start in either of two states. It starts as running when the agent starts it, or as idle when the agent starts it after the session's budget has been reached.